**Keeping a lasting reference to a role**

An integration that saves a pointer to an RBAC Role from the Claude API should save the role's `id`, a value such as `rbac_role_016J8xVtKpDq3Wy9ZmN2hR4s`. A name like "Project Editor" is the wrong thing to keep: on a built-in role, the name is Anthropic's label for the access granted, and Anthropic may change it. That changeable name is the `display_name` field, returned by the beta List RBAC Roles endpoint (`GET /v1/organizations/rbac_roles`) for Claude Enterprise organizations only.